**Q: Just clicked Analyze on NVDA in the research-desk Scorecards tab. What am I supposed to look at while it runs?**

Open the session link in the progress card, which takes you to the Claude Console. The research-desk workshop, a Claude Managed Agents exercise in Anthropic's cwc-workshops repository, points to three things there. First, the specialist sub-agents appear as threads. Second, you can see the outcome kickoff (the event declaring the task and its rubric) along with the grader's `span.outcome_evaluation_*` events. Third, the agent writes `scorecard.json` plus a memory note. Once the run finishes, the validated scorecard appears in the Scorecards table, and the Memory tab shows the note under `/companies/NVDA/`.